**Briefing: The Measurement Tools of Funnel's Claude Plugin**

*Subject.* Funnel appears among the plugins in the Claude marketplace on claude.com, where it offers cross-channel marketing analytics across 600+ connectors. This briefing covers the tools whose names start with `measurement_`. By name, they fall into three families.

*Accounts, performance and saturation (four tools).* Two are list tools: `measurement_list_accounts_and_partitions` and `measurement_list_performance_channels_and_sources`. Two are get tools: `measurement_get_performance_report` and `measurement_get_source_saturation_curve`.

*Forecasting (three tools).* Each uses a different verb. `measurement_list_forecast_channels` is the list tool, `measurement_get_forecast_model_accuracy` is the get tool, and `measurement_run_forecast_what_if` is the only measurement tool whose verb is "run".

*Media plans (six tools).* This is the largest family:

1. `measurement_list_media_plans`
2. `measurement_get_media_plan`
3. `measurement_get_media_plan_run_status`
4. `measurement_get_media_plan_projected_results`
5. `measurement_compare_media_plans`
6. `measurement_create_media_plan`

Half of the media plan tools use the verb "get", for the plan itself, its run status and its projected results. The family also holds the only measurement tool with the verb "compare" and the only one with the verb "create".

*Tally by verb.* Across the three families, six tools use "get" and four use "list". The verbs "run", "compare" and "create" appear once each. Four tools for accounts, performance and saturation, three for forecasting and six for media plans make 13 measurement tools in Funnel's plugin.